**Java version of Python's `http_client`?**

*Our Python service hands the Anthropic SDK its own HTTP client. We're rebuilding it in Java, with a TypeScript tool alongside. What do I set in each?*

The HTTP client is the component that sends the request once middleware has run. All three SDKs let you replace it when you create the client, under different names:

- Python: `http_client`
- Java: `ClientOptions.builder().httpClient()`
- TypeScript: `fetch`

For the Java rebuild, supply your client through `ClientOptions.builder().httpClient()`. For the TypeScript tool, set `fetch`. Any middleware you register keeps working after the swap, because a request reaches the HTTP client only after all middleware has run its "before" code.